**From stopping event to `stop_details` type**

Each way a response can end in the beta Claude Messages API has a matching label. A natural finish is `end_turn`, a tool call is `tool_use`, and a written stop sequence is `stop_sequence`. Hitting the token cap gives `max_tokens`, hitting the server's timeout gives `server_timeout`, and filling the context window gives `model_context_window_exceeded`. Server-side compaction of the conversation is labelled `compaction`, and output that fails to match the supplied schema is labelled `schema_enforcement_failed`. Together with `refusal` and `pause_turn`, these eight labels are the `type` values of the response's `stop_details` object.